**I sent `previous_message_id` with a perfectly valid response ID, but that earlier call was a plain request with no `diagnostics`. Is there anything to compare?**

There isn't, because the Claude API stored nothing for that earlier call. Cache diagnostics compares a new request against a fingerprint, a lightweight record of a prior request keyed by its response `id`. The API saves a fingerprint only when the request includes the `diagnostics` object. That object is the opt-in, and a request that omits it leaves no fingerprint behind.

For this reason `diagnostics` belongs on every turn of the conversation, not only on the turn you're investigating. Send `"diagnostics": {"previous_message_id": null}` on the first turn, then pass the previous response's `id` on each later turn.